Reference material in `/workspace/templates` can be protected from an agent's `write` and `edit` calls when tools run in a self-hosted Claude Managed Agents sandbox. The protection has a boundary, since a command issued through `bash` is not stopped by it. For a session's memory stores, the SDK's `EnvironmentWorker` registers the directories in the confinement lists without your involvement. For other folders like the templates, the setting that produces the refusal is `read_only_roots` on `AgentToolContext` (`readOnlyRoots` / `ReadOnlyRoots` in other SDK languages).